A data-cleaning product runs long jobs as sessions in Claude Managed Agents, each session being one stateful interaction with a saved agent. The developer sketches a toggle that would let an operator move a job to a different serving geography halfway through.

That toggle can't work on a job in progress. The `inference_geo` pin, which selects the geography serving model requests, is fixed for a session's lifetime and can't change mid-session.

The choice belongs before the job starts, in one of two places. It can be set on the agent, inside its `model` object. It can also be set or cleared for a single session with a `model` override at session create. An override that sets it looks like this:

```json
{"id": "claude-opus-5-6", "inference_geo": "global"}
```

An override that omits `inference_geo` clears the agent's pin for that session. The toggle fits on the "start job" form, and a different geography later requires a new session.